Claude for Financial Advisors, Anthropic's offering for advisory firms, divides the work between Claude and the human advisor. Anthropic states the split in two sentences addressed to advisors: "Claude does the heavy lifting. You give the advice." The offering's ready-made workflows cover meeting prep, follow-ups, CRM (customer relationship management) updates and compliance checks, while giving advice remains the advisor's part.